Someone who wants to browse air cargo rates or track air cargo directly from Claude can find a plugin for those jobs in the Claude marketplace. That plugin carries the tagline "Instant air cargo rates, quotes & tracking", and its name is CargoAi. The page for it is claude.com/marketplace/plugins/cargoai.